**Support thread: "My project export has no tags"**

**Customer:** We use the Compliance API on Claude Enterprise. Members tag their projects, but List projects never shows a tag.

**Support:** That is expected. A project is a bundle of related chats with custom instructions, knowledge base content, and attached files or text documents, and its data is split over four endpoints: List projects, Get project details, List project attachments, and Get project document content. Tags come only from Get project details, in a `tags` object.

**Customer:** That worked, but a few projects return `{}`.

**Support:** `tags` is never `null`, so `{}` is the empty case. It appears, for example, for a deleted project or for an organization that isn't eligible for tags. A failed read looks different: when the API can't read a project's tags, the request returns a 503 error.

**Customer:** We plan to refetch details whenever `updated_at` moves.

**Support:** That can miss edits, because changing a tag might leave `updated_at` as it was. Watch the Activity Feed for `claude_project_tags_updated` instead.

**Customer:** Does the activity give us the new value?

**Support:** No. It names the IDs of the tag keys that changed and contains neither a key's text nor a value. Call Get project details to see the tags as they are now. For a key's text, get the tag key by its ID with an Enterprise Admin API key that has the `read:project_tags` scope.

**Customer:** Some teams use the new projects experience. Do we need other endpoints?

**Support:** The same four return those projects, where Claude runs the work in remote sessions. One difference to expect is that their attachments are sorted by file path and not by `created_at`.